A marketing tool lets users watch an agent draft and send campaign messages, and the product team wants a stop button. The developer needs to know what pressing it can promise.

In Claude Managed Agents (beta), the button should send the `user.interrupt` event. It stops the model response immediately, although a tool call that is already running can complete first. The session then goes `idle` and resumes when the application sends its next message.

Two limits should shape the button's label. First, an interrupt ends no workflow run, and an open run can keep the session in the `running` state. To stop such runs, the application also sends a `user.message` asking the agent to stop them. Second, an interrupt reverses nothing: whatever the agent already did or sent stays done, so campaign messages that went out before the click are not recalled.